Rafael is writing a fantasy novel in a classic Claude project on a Max plan. While asking for a dinner recipe in an ordinary chat, he notices Claude mentioning one of his characters. He would like the story world to stay in its own space.

Each Claude project has its own memory. Inside a project, Claude uses that project's memory together with memory from chats outside projects, but not memory from other projects. New memory is saved to the project, and when memory is turned on, Claude can reference it in chats outside projects too. That explains the character in the recipe chat.

To keep the novel's memory separate, Rafael opens the project's page and turns off "Use account memory" under Memory. On Team and Enterprise plans, owners decide whether memory is available at all.